Snow reports for a ski resort's lobby screens used to come from a Go program that looped over Claude's response blocks looking for text. The replacement is in Rust, and its author is hunting for the matching loop.

The Anthropic Rust SDK quickstart doesn't use one: `message.text()` gives the response text, and `println!` prints it directly. The request takes three steps. `MessageParam::user(...)` creates the user turn, `MessageCreateParams::builder()` assembles the model, token limit and messages, and `client.messages().create(params).await?` sends it to the Messages API.

```rust
let client = Client::from_env()?;

let question = MessageParam::user(
    "Write an upbeat snow report: 20 cm fresh powder, all lifts open.",
);
let params = MessageCreateParams::builder()
    .model(Model::ClaudeOpus5_6)
    .max_tokens(1000)
    .messages([question])
    .build();
let message = client.messages().create(params).await?;

println!("{}", message.text());
```

`Model::ClaudeOpus5_6` stands for `claude-opus-5-6`. This code belongs inside `#[tokio::main] async fn main() -> anthropic::Result<()>`.